**Q: I made thumbnail grids for two decks in one folder with Anthropic's `pptx` skill, and the first deck's grids got replaced. What happened?**

You probably left out the prefix argument. The script in the anthropics/skills `pptx` skill has this form:

```
python scripts/thumbnail.py deck.pptx [prefix]
```

It makes a labeled grid of every slide, which is meant for picking template layouts. When no `prefix` is given, the value defaults to `thumbnails`, and that overwrites the grids of any other deck processed in the same directory. For this reason the skill says to pass `prefix`, so give each deck its own.

Note also that `thumbnail.py` works on `.pptx` files only, unlike the skill's `scripts/slide_text.py`, which reads `.potx` templates as well.